**Q: A repo I cloned lists an MCP server I don't want running. Is there a way to block just that one in Claude Code?**

Add a `disabledMcpjsonServers` entry for it. That setting makes Claude Code reject a server from `.mcp.json`, the project's file of MCP servers, by name. Do this before using `claude -p` in a repository you didn't write, because in a never-trusted folder `claude -p` connects `.mcp.json` servers without asking, approved or not. If you'd rather exclude all of the project's `.mcp.json` servers, there are broader options: `--bare` skips them along with the project's hooks, skills, custom commands and subagents, and `--setting-sources user` makes Claude Code read neither `.mcp.json` nor the project's settings files.